`client.messages.create` in the Anthropic Python SDK accepts `inference_geo="us"` to request US-only inference from the Claude Messages API, on Claude 4.6 and later models. The returned `usage` object carries `inference_geo` alongside `input_tokens` and `output_tokens`, and that field states where inference actually ran.

```python
import anthropic

client = anthropic.Anthropic()

response = client.messages.create(
    model="claude-opus-5-6",
    max_tokens=1024,
    inference_geo="us",
    messages=[{"role": "user", "content": "Name three sorting algorithms."}],
)
print(response.usage.inference_geo)
```